**Q: Can several post-parity fixes share one change? And what if a fix shifts some other output too?**

Neither is allowed under `prompts/06-post-parity.md`, the post-parity burndown prompt in Anthropic's Claude Code Migration Kit. Each `BUG(port)`, `TODO(port)` or `PERF(port)` marker that Claude classifies as "fix now" ships as its own flagged change: "one marker, one change". Every such change re-runs the parity referee and must prove that the only behavior that changed is the marked defect. Side effects get a strict ruling: "a fix that moves any other output is two changes, and a failed review". A fix that corrects its marked defect and also alters a second output does not pass.